**Q: What does "Request timed out" mean in Claude Code, and how long does it wait before giving up?**

The API didn't respond before the connection deadline. The default request timeout is 10 minutes, and the `API_TIMEOUT_MS` environment variable sets it in milliseconds, with a default of `600000`. The value is the time each request attempt has to receive its response headers. It doesn't limit how long a streaming response runs after that.

Start by retrying the request. For a slow network or proxy you can raise the value, here to 15 minutes:

```bash
export API_TIMEOUT_MS=900000
```

A non-streaming attempt in a local session waits 300 seconds unless you set a positive value.